**Sub-agents in the Claude Agent SDK (Python)**

A sub-agent in the Claude Agent SDK for Python is a worker for the main agent. It is spun up on demand, runs to completion, returns one answer and is then discarded. Each sub-agent has its own isolated context window. Unlike the main agent, which sees the conversation history, a sub-agent sees nothing but the prompt that the main agent passes to the `Task` tool when invoking it.